**Three repository errors in the Claude Tag API, compared**

In the beta Claude Tag API, a Bundle grants access to repositories, and a request can carry two lists of entries: `repositories` and `read_only_repositories`. Three errors concern entries that a request adds. All three use HTTP status 400.

| Error code | Trigger | Details object | Field that names the entries |
|---|---|---|---|
| `repository_read_only` | An added entry of `repositories` would raise read-only access that the Bundle grants, and the request leaves `read_only_repositories` out | `BetaRepositoryReadOnlyErrorDetails` | `repositories` |
| `repository_writable` | An added entry of `read_only_repositories` names a repository that the Bundle grants write access to, and the request leaves `repositories` out | `BetaRepositoryWritableErrorDetails` | `repositories` |
| `repository_renamed` | An added entry is a former name of a repository that is available to the organization | `BetaRepositoryRenamedErrorDetails` | `current_names` |

The first two errors mirror each other. Each needs two conditions together: an added entry that clashes with the access the Bundle already grants, and the other list missing from the request. Both report the offending entries in an array of strings called `repositories`, exactly as sent and in the order sent. That field name stays `repositories` even for `repository_writable`, where the entries came from `read_only_repositories`.

The third error is about names. The repository is available to the organization, but the request used an old name for it. Its details hold a map in place of an array: each such entry, as sent, is paired in `current_names` with the repository's current entry.